Once a risk tier is chosen for an AI system, the reason is recorded beside it: a single sentence naming the article or Annex entry of the EU AI Act that matched. The sentence carries the tag `[verify against current AI Act text]`, because the lawyer owns verification. Claude writes the tier and this sentence, stored as `tier_basis`, at the end of the tier step in the ai-governance-legal plugin's `/ai-inventory` skill.